**Worked Example: From Spreadsheet to Board Deck with Rockhopper MCP**

Rockhopper MCP gives an AI assistant access to the versions, change history and approval status of files enrolled in a Rockhopper workspace. Suppose an analyst is drafting a board deck that depends on an enrolled spreadsheet model.

**Pulling the numbers.** The analyst asks the assistant for a metric from the model. Rockhopper MCP lets the latest approved version of a model or metric be pulled straight into the draft. Rockhopper says this keeps users from working from a stale copy.

**Inspecting a newer version.** A later version of the spreadsheet is awaiting sign-off, so the analyst asks what is different. Rockhopper MCP shows exactly what changed between versions at the level of the individual cell, and it indicates whether a person or an AI agent made each edit. The tools in the version and change-history group are:

- `create_version`
- `get_file_versions`
- `get_cell_history`
- `get_unattributed_changes`
- `discard_changes`

**Handling the review.** Having read through the changes, the analyst wants that version approved before its figures go into the deck. A review in Rockhopper MCP applies to a specific version of a file, and users can request, approve or cancel one without leaving their workflow. The matching tools are `create_review_request`, `approve_review` and `cancel_review`, and `get_reviews` completes the review group.

If the newer version is approved and becomes the latest approved one, the analyst can repeat the first step and pull its figures into the deck.